Someone reaching Workday through Claude may ask whether Workday's usual controls still hold. One Claude marketplace listing says that they do: permissions, approval chains, and business rules are the same for every answer given and every action taken, and only information that the individual is allowed to see is used. These are the listing's own claims about the plugin called Sana from Workday.